**Expensify in the report-builder skill**

Expensify is described as read-only search by the report-builder skill in Anthropic's Small Business plugin. The search spans expense reports, individual expenses, invoices, trips, totals grouped by category, and approval-state statuses. Receipt substantiation, meaning whether an expense has a receipt attached, is a first-class filter. The skill's example is "expenses over USD 75 with no receipt attached", which it calls a real query and a genuinely useful report.